**Life cycle of an access token from a `wag` credential**

The access token behind a `wag` credential (workload authorization grant, a beta feature of Claude Managed Agents) belongs to one agent and one credential. Anthropic obtains it when a call to the MCP server first needs it. From then on, all sessions of that agent using the credential share it. Two things prompt Anthropic to request a replacement: the token approaching expiry, and a 401 from the server.